**To size a task budget, can I just read the usage numbers off my agent's last response?**

One response isn't enough. A task budget (Messages API beta, header `task-budgets-2026-03-13`) covers the whole agentic loop, so add up `usage.output_tokens`, which includes text, thinking and tool calls, across every request in the loop. Then add the tokens of the tool results you append between requests. Take these measurements with `task_budget` unset. In the Python SDK with Claude Opus 5.6:

```python
client = anthropic.Anthropic()
spent = 0

response = client.messages.create(
    model="claude-opus-5-6",
    max_tokens=4096,
    messages=[{"role": "user", "content": "Find unused dependencies."}],
)
spent += response.usage.output_tokens  # repeat for each request in the loop
```

The per-task figure is `spent` plus the tool result tokens.